**Q: Our GCP setup uses Workload Identity Federation with X.509 certificates. Does Claude Code need some special plugin for that on Vertex?**

Nothing special is required. Claude Code on Google Cloud's Agent Platform (formerly Vertex AI) relies on standard Google Cloud authentication, and X.509 certificate-based Workload Identity Federation works through the same Application Default Credentials chain. Point the `GOOGLE_APPLICATION_CREDENTIALS` environment variable at your credential configuration file:

```bash
export GOOGLE_APPLICATION_CREDENTIALS=/path/to/credential-config.json
```

Keep in mind that the credential file doesn't decide which project receives the requests. Claude Code addresses them to the project in `ANTHROPIC_VERTEX_PROJECT_ID`, even when the file carries a different one.